**Glossary: the vocabulary of a Claude Managed Agents event loop in Go**

These terms come up when streaming a session through the beta `client.Beta.Sessions.Events` methods of the Anthropic Go SDK.

**Inbound union.** `anthropic.BetaManagedAgentsStreamSessionEventsUnion`, the type of `stream.Current()`. It exposes `ID` and `EvaluatedPermission` with no conversion, which is why the check for a tool call awaiting a decision (an `ask`) sits above the type switch and sees every event.

**Outbound union.** `anthropic.BetaManagedAgentsEventParamsUnion`, the element type of the `Events` slice in `anthropic.BetaSessionEventSendParams`. Setting `OfUserMessage` makes it a message to the agent, and setting `OfUserToolConfirmation` makes it an answer to a paused call. Both go out through `client.Beta.Sessions.Events.Send`.

**`AsAny()`.** The method that turns the inbound union into a concrete event for a type switch.

**Agent message event.** `anthropic.BetaManagedAgentsAgentMessageEvent`. Its `Content` holds blocks, and displaying the reply means printing each block's `Text`.

**Agent tool use event.** `anthropic.BetaManagedAgentsAgentToolUseEvent`. Its `Name` field identifies the tool in use.

**`events:`.** A label on the `for` statement. In Go a bare `break` inside a `switch` leaves only the switch, so a case that must stop reading altogether says `break events`.

Several of the terms appear together here:

```go
events:
for stream.Next() {
    current := stream.Current()
    // test current.EvaluatedPermission here, before the switch
    switch event := current.AsAny().(type) {
    case anthropic.BetaManagedAgentsAgentMessageEvent:
        for _, block := range event.Content {
            fmt.Print(block.Text)
        }
    case anthropic.BetaManagedAgentsAgentToolUseEvent:
        fmt.Printf("\n[Using tool: %s]\n", event.Name)
    case anthropic.BetaManagedAgentsSessionStatusTerminatedEvent:
        break events
    }
}
```

A complete loop also has cases for idle and error events.